A bug report or feature request discussed in a Slack thread can become a pull request posted to that same thread. Tagging @Claude starts the handoff: the entire thread is read, the task is handled in stages, and the pull request comes back where the conversation took place. The team can see the exchange because it remains in the channel history. Anthropic describes this Slack handoff on its Claude Code for Enterprise page.